**What does "Opus (latest)" mean in the DM model selector?**

*The model list on Claude's Home tab in Slack shows "Opus (latest)" above the numbered versions, and the list seems short. What's going on?*

**Opus (latest)** is a family option. The Claude Tag selector for one-to-one direct messages, shown when model selection is enabled for your organization (Team and Enterprise plans), lists each model family this way ahead of the specific versions. Choose a family option and every new direct message conversation begins on the newest model of that family. As for the length of the list, the selector includes only models your organization allows, so anything outside that set won't appear. Conversations already underway aren't changed by your selection.